An intermediary that sits between an MCP client and server can route or inspect a request by reading HTTP headers instead of parsing the JSON-RPC body. This works because certain body fields are duplicated into headers, although the body stays authoritative. In Model Context Protocol revision 2026-07-28, the transport that provides this header mirroring is Streamable HTTP.